**What's the smallest Python request that uses Claude web search with dynamic filtering?**

*Minimal working example, please. Python SDK.*

The tool entry takes two fields, `type` and `name`. Choosing `web_search_20260318` gives you dynamic filtering by default, so Claude runs code to narrow the search results before reading them. This Messages API call uses `claude-opus-5-6`:

```python
client = anthropic.Anthropic()

response = client.messages.create(
    model="claude-opus-5-6",
    max_tokens=4096,
    messages=[
        {
            "role": "user",
            "content": "Search for the current prices of AAPL and GOOGL, then calculate which has a better P/E ratio.",
        }
    ],
    tools=[{"type": "web_search_20260318", "name": "web_search"}],
)
print(response)
```

There's no code execution entry in `tools`, since the API provisions it when filtering runs. `allowed_callers` is absent as well, because its default already enables filtering on this version.